The engineer who built the alert receiver for a bike-share support bot is leaving, and a teammate is asked to swap out the secret for the URL that Anthropic notifies. She can see the endpoint with her personal key, yet her account's organization role is `developer`.

For organization webhooks (beta on the Claude API, header `webhooks-2026-10-07`), that role allows only listing and getting endpoints. Replacing a signing secret sits with creating, updating, and deleting endpoints, and these requests need more:

* An Admin API key can make every endpoint management request.
* A personal key, a service account key, or an `org:admin` access token works if the account's role is `admin`. The keys must be scoped to the organization, and a token scoped to a non-default workspace can't manage endpoints at all.

She needs an Admin API key or a colleague with the `admin` role.